**Q: So growth-pulse sends all its connector calls at once and keeps any errors out of the body of the brief?**

Yes, on both points. The growth-pulse skill in Anthropic's Small Business plugin has a parallel-pull rule under which every connector call goes out in one batch. The skill notes that a pulse, its growth brief for the business owner, routinely touches five or six systems.

When a call fails, Claude is told to record the failure internally and list it once in the appendix. A connector error is never to surface in the middle of the brief, because, in the skill's words, "the owner asked about growth, not about integrations."